Priya runs IT for a design studio with a mixed fleet: Intel iMacs, Apple Silicon MacBooks, x64 Windows desktops, and a few ARM64 Windows laptops, some on Windows 11 and one still on Windows 10. She needs to know how many different installers to collect for the Claude desktop app, which hosts Claude Code in its Code tab.

For the Macs, one download is enough, because the macOS version is a universal build that runs on both Intel and Apple Silicon. The standard Windows download handles x64 processors and also ARM64 machines running Windows 11. The exception is the ARM64 laptop on Windows 10, which needs the separate ARM64 installer. Priya therefore gathers three installers in total.